**The "Keep research focused" pattern**

"Keep research focused" is a pattern for Claude Opus 5.6 agents that use search or document tools and read more than a task needs. It puts this text at the start of the system prompt:

```text
Keep each tool output small. Use narrow search terms and print only the few lines or the one section you need. Widen only if the first look misses. The reader sees only your final answer, not your research, so anything you found and left out is lost to them.
```

The text isn't recommended for coding. It slightly lowered web research and workflow evaluation scores in Anthropic's testing, so check quality on your own tasks.